**If I move my MCP server to Streamable HTTP, is it automatically shared with everyone? And does Claude Code still launch it for me?**

No on both counts. Streamable HTTP is the MCP transport, meaning the method of exchanging messages, that uses a URL. Starting the server becomes your job, and an app such as Claude Code then connects to it at that URL. That differs from the stdio transport, where Claude Code starts the server for each session. Who can use a Streamable HTTP server depends on where it runs. On your own computer, it remains yours alone. Deployed to a hosting service, it can be used by many people.